`group` is the object that lists dimensions in each usage row of the Usage and Cost Analytics API (beta). Its fields are `product`, `model`, `context_window`, `inference_geo`, `speed`, `slack_channel_id`, `claude_tag_category`, `claude_tag_user_id`, `rbac_group_id`, `workspace_id`, `service_tier`, `user_profile_id`, `agent_id`, `environment_id`, `deployment_id`, `session_id`, `actor`, `actor_type` and `api_key_id`. A query made with `group_by=["model"]` fills in `model` only, for example `"claude-sonnet-5"`, and leaves each remaining field `null`.